Three hosts make up the default SSRF allowlist for nightly plugin SHA bumps: `github.com gitlab.com bitbucket.org`, set through `allowed-hosts` and matching the list in `validate-plugins`. The marketplace file is read from `.claude-plugin/marketplace.json` unless `marketplace-path` says otherwise, and an internal npm mirror is used only if `npm-registry`, empty by default, is filled in. One default comes with advice to override it: `claude-cli-version` is `latest`, and the README says "pin in your workflow". These inputs belong to the `bump-plugin-shas` action in anthropics/claude-plugins-community.